Personal keys and service account keys for the Claude API can be scoped to the organization, and that scope brings an extra requirement. When such a key is used with the Anthropic Java SDK, the workspace ID has to be set in the `anthropic-workspace-id` request header. The condition has two parts: the key is a personal or service account key, and its scope is the organization. The Java SDK includes a per-request option for selecting the workspace.